Fixing the agent is only the first part of the repair when an archived subagent has paused a cron-scheduled deployment in Claude Managed Agents (beta). Removing or replacing the subagent changes the agent, but the deployment stays on the version it already had. It must itself be updated, passing the same agent ID in `agent`, to reach the latest version, and after that it is unpaused. The sign of this situation is a failed deployment run, written by the first trigger after the archiving, with error type `agent_archived_error`.